After a genealogy research service absorbed a smaller rival, its developer found two Ruby codebases that both reach Claude through Google Cloud, each with a differently named client class. The cleanup plan was to keep one name and delete the other as a duplicate.

The names are not aliases. In the Anthropic Ruby SDK, each class belongs to a separate offering:

| Offering | Ruby class | Gem required |
|---|---|---|
| Claude Models on Google Cloud (Google managed) | `Anthropic::VertexClient` | `googleauth` |
| Claude Models on Google Cloud (Anthropic managed) | `Anthropic::GoogleCloudClient` (beta) | `googleauth` |

The developer should find out which offering each codebase uses and keep the matching class. The dependency list offers no clue, because `googleauth` is required in both cases. A merged `Gemfile` lists that gem once, next to `anthropic`.